**Q: I came across a skill called slack-search in Anthropic's knowledge-work-plugins repo. What is it for, and when is it supposed to kick in?**

The slack-search skill belongs to the partner-built Slack plugin in the GitHub repository anthropics/knowledge-work-plugins. It is written guidance for searching Slack effectively, covering messages, files, channels and people. The skill says to apply it whenever information has to be found in Slack, and it names two cases. One is a direct request, where a user asks to locate messages, conversations, files or people. The other is background work, where context has to be gathered before answering a question about what's happening in Slack.